# Design note: running server tools through the Message Batches API

**Context.** A nightly job writes research summaries with Claude. Nobody waits on the output, so we are moving it from the synchronous Messages API to the Message Batches API, which processes submitted requests asynchronously. The job depends on server tools, which run inside a server-side agentic loop.

**Tool availability.** Every server tool works in batch requests: web search, web fetch, code execution, MCP connectors, advisor, and tool search. The batch worker executes the same server-side agentic loop that the synchronous Messages API uses, so the job keeps its tools after the move.

**Turn length.** A batch request has no open connection to keep alive. As a result, the loop can go through more iterations in one turn than a synchronous request would before returning `stop_reason: "pause_turn"`.

**Incomplete turns.** Longer turns do not remove pauses. A result carrying `pause_turn` represents a turn that did not complete, so our results reader must check the stop reason before storing a summary as final. To carry the turn on, we submit the paused assistant content in a follow-up request according to the `pause_turn` continuation pattern. That follow-up can be batch or synchronous. Our requests do not enable the Resumable Messages beta, whose paused results are continued in a later batch with a resumption token.

**Web search volume.** The batch worker throttles `web_search` per organization, which keeps highly concurrent batch processing from using up the organization's web-search rate limit. Throttled requests are retried by the batch automatically, so we will write no handler for them. The schedule needs slack, because very large web-search batches might take longer to complete.